**I'm using tool use on the Claude API to get JSON back. I've defined a schema and added error handling and tests. Is that everything?**

Those steps can be useful, but they miss the setup points that a reference answer in the Claude Cookbook's retrieval augmented generation (RAG) guide (July 2, 2024) treats as critical. It names three for producing JSON output through tools:

1. Provide a single tool.
2. Set `tool_choice` explicitly.
3. Write the tool's name and description from the model's perspective.

In the guide's recorded evaluation, a generated answer concentrated on schema definition, error handling and testing. The judge, Claude 3.5 Sonnet, marked it incorrect because it mentioned neither the `tool_choice` configuration nor the perspective from which tools should be defined.